**Field guide: matching a 400 message to its fix in Claude extended thinking**

Extended thinking is a deprecated Claude API setting for earlier models. A request turns it on with `thinking.type` set to `enabled` and gives Claude a fixed thinking budget in `budget_tokens`. Each message below arrives as a 400 `invalid_request_error`, so the status code can't tell them apart and the wording has to.

**The message says `"thinking.type.enabled" is not supported for this model.`** The chosen model has no extended thinking. The rest of the message names the replacement: control thinking behavior with `thinking.type.adaptive` and `output_config.effort`.

**The message says `thinking.enabled.budget_tokens: Input should be greater than or equal to 1024`.** The budget is below the minimum. Bring `budget_tokens` up to at least 1,024.

**The message begins "`max_tokens` must be greater than `thinking.budget_tokens`".** The budget has reached or passed `max_tokens`. Either number can move: increase `max_tokens` or reduce the budget. This message occurs only when interleaved thinking, meaning thinking after tool results, isn't in effect.

**The message says "`thinking.budget_tokens` should not exceed maximum possible tokens in the context window."** This one comes with the interleaved thinking beta, `interleaved-thinking-2025-05-14`, when the budget is bigger than the model's context window. Cut the budget until it equals the context window size or falls under it.

**The message says `Thinking may not be enabled when tool_choice forces tool use.`** The request set `tool_choice` to `any` or to a named tool. Change it to `auto` or `none`, the two values that extended thinking accepts.